**What does my PreToolUse hook actually get handed in Claude Code?**

*I'm writing my first hook and want to look at a tool call before it runs. What information do I have to work with?*

A PreToolUse hook runs after Claude creates the tool's parameters and before Claude Code processes the call. On top of the common input fields that hooks receive, it gets three more: `tool_name`, `tool_input`, and `tool_use_id`. A command hook reads this JSON from stdin, and an HTTP hook gets it as the POST request body.

The contents of `tool_input` vary by tool, so check `tool_name` first. A `Bash` call carries `command`, while a `Write` call carries `file_path` and `content`:

```json
{
  "hook_event_name": "PreToolUse",
  "tool_name": "Write",
  "tool_input": {
    "file_path": "/path/to/file.txt",
    "content": "file content"
  }
}
```

The example is shortened and omits `tool_use_id` and most common fields.